A backend programmer on a multiplayer shooter needs her game's store, its payment step and her own servers to agree on who a player is. One colleague's notes say "Xsolla Login" and another's say "NewID," and she is unsure whether they are two products. They are one: Xsolla Login is also known as NewID. It is the player identity layer that issues JWTs, the tokens identifying a player, for the Store, Pay Station, webhooks and the partner's own backend. The Xsolla AI Toolkit, a plugin in the Claude marketplace, has a skill named `login-setup` that integrates it, and that skill covers Publisher Account configuration. Since the JWTs serve both the Xsolla services and her servers, `login-setup` is the skill that fits her identity problem.